An office manager at an architecture firm hears from a new draftsperson that she asked to join the company's Claude organization and nothing happened. Instead of asking each admin whether they remember it, he can read the Compliance API activity feed, `GET /v1/compliance/activities`, which records join requests. The type `org_join_request_created` means that a user requested to join an organization, and `org_join_request_dismissed` means that an admin dismissed a request. An instantly approved request appears as `org_join_request_instant_approved`, while `org_join_requests_bulk_dismissed` (with the plural "requests") shows that an admin bulk-dismissed join requests. The `activity_types[]` parameter filters the feed by type:

```http
GET /v1/compliance/activities?activity_types[]=org_join_request_created&activity_types[]=org_join_requests_bulk_dismissed
```

This filter cannot be combined with `exclude_activity_types[]`. A page can hold fewer than `limit` activities while `has_more` is `true`, so he keeps paging until `has_more` is `false`.